**Computer toolset safety: who handles each step**

The beta computer toolset in the Claude Python and TypeScript SDKs comes with five safety steps for any machine that isn't throwaway. Responsibility splits four to one:

| Step | Handled by |
| --- | --- |
| Isolate the desktop | Your driver and deployment |
| Gate actions with real effects | The SDK, through the `confirm` callable you pass |
| Keep terminals, run dialogs and launchers off | Your driver and deployment |
| Refuse input that the desktop shouldn't honor | Your driver and deployment |
| Treat the screen as untrusted | Your driver and deployment |

The computer use tool's security considerations apply in addition.